**Q: Claude on Vertex AI, working from my laptop. What auth step comes first?**

Authenticate with GCP (Google Cloud) before you try to access any Claude model on Vertex AI. The command is:

```
gcloud auth application-default login
```

Running it authenticates your local environment, and it has to happen before your code calls Claude models through Vertex AI. This is the step given as the reference answer, the one treated as correct, in the evaluation set of the Claude Cookbook guide "Retrieval augmented generation", which Anthropic published on July 2, 2024. It applies to reaching Claude through Vertex AI specifically.